Developers who use Claude through Amazon Bedrock or Google Cloud have a dedicated course for either provider on Claude Academy, both under "Build with the API" and both carrying a completion badge. For Google Cloud, the 8.5 hr course with 66 lessons and 9 quizzes is "Claude on Google Cloud". For Amazon Bedrock, the 8 hr course with 65 lessons and 8 quizzes is "Claude with Amazon Bedrock".